**Answering when the log has the fact, and when it doesn't**

An attorney asking what one person said about a subject should get an answer tied to specific log entries by ID. An empty result has its own form: Claude is to say that it has not seen any information on the topic in the investigation log, give the number of entries reviewed, and mention that this may be worth flagging as a gap. Both instructions define the factual query in the internal-investigation skill, which is part of the employment-legal plugin in Anthropic's claude-for-legal repository.